A session in Claude Managed Agents (beta) depends on an agent that already exists. The agent object is where the model, system prompt and tools are set, so it has to be in place before `client.beta().sessions().create` is called. For code written with the Anthropic Java SDK, this makes `client.beta().agents().create()` the required first step. In production that step belongs in setup, outside the request path, and its returned ID is stored for later sessions.